Transcripts of Claude Managed Agents sessions stay stored until the developer deletes them, as sessions are stateful resources. The beta feature's status for zero data retention, abbreviated ZDR, is "not eligible." That status has one carve-out, which requires two conditions together: the Managed Agents deployment is self-hosted, and it falls under Legacy ZDR.